An appliance-repair company's technician app answers questions about the same dishwasher service manual all day long. In the current build, the backend attaches the whole manual to each request it sends to Claude, and the developer is tired of shipping an identical document over and over.

The Files API, one of the APIs in the Claude API, addresses this pattern: it uploads and manages files so that they can be used across multiple API calls. The manual becomes an uploaded file that many technician questions can draw on.

Two endpoints at `https://api.anthropic.com` are involved. The backend uploads the manual with `POST /v1/files`, and it uses `GET /v1/files` when managing the files it has uploaded, for instance to check which manuals are there.